**Ranges on machine hours in the quote-build skill**

Claude for Manufacturing, a reference plugin in Anthropic's claude-plugins-official repository, includes a quote-build skill that estimates machine hours for each operation in a make-to-order quote. It ranks its evidence on a four-rung ladder: rung 1 is a routing for the revision being quoted, rung 2 is actual hours from closed work orders, rung 3 is hours derived from part geometry, and rung 4 is first principles.

Every operation receives three figures (low, expected and high) for setup and three more for run. These ranges belong on the internal cost sheet only, and each bound states what produced it.

How the bounds are obtained depends on the rung:

- **Rung 1.** The routing standard is the expected value. Recorded actuals for the same operation supply low and high when there are any. Without them, the range collapses to one point, printed as "no spread available".
- **Rung 2.** The expected value is the median of the recorded work orders. The lowest work order gives the low bound and the highest gives the high bound.
- **Rung 3.** If both geometry methods ran (the CAM path in Fusion and the formula-based feature path), they bound each other. If not, the cutting data's own spread is used where the table provides one. Failing that, the range is a single point.
- **Rung 4.** The range is whatever the stated assumptions yield, and every assumption is named.

One method is ruled out at every rung: a percentage band that nobody measured. The skill describes an unsourced "±15%" as "an invented number with a plus-minus sign."